**`forceLoginOrgUUID` and Enterprise Admin Console commands**

`forceLoginOrgUUID`, in a computer's managed settings, affects whether Claude Code in the terminal accepts an organization's commands from the Enterprise Admin Console, such as `hooks` and `statusLine`. If the setting names the organization, the computer accepts them. If it doesn't, or the computer has no managed settings at all, the computer accepts them in a user account only when no other organization's commands ran in that account in the last 30 days. `allowedAdminConsoleOrgUUIDs` doesn't change that rule.